The `playground` skill in Anthropic's claude-plugins-official repository makes "Single HTML file" a core requirement for every playground, the interactive explorer it builds. All CSS and JavaScript must be inlined, and no external dependencies are allowed. The skill lists external dependencies among its common mistakes and gives the reason in one line: "if CDN is down, playground is dead".